Someone deciding whether to make a deck, one-pager, social graphic or mockup in a general chat tool or in Claude Design can find the question treated in an Anthropic webinar. The session promises both sides, covering the cases in which Claude Design beats the chat tool and those in which it doesn't. It is available on demand under the name "Getting Started with Claude Design".